How many tool declarations does it take before Claude can zoom, type, click and capture the screen? One. Instead of listing `zoom`, `type`, `left_click` and `screenshot` separately, a Messages API request declares the toolset that contains them, and Claude receives all 17 member tools:

```json
"tools": [{"type": "computer_toolset_20260801"}]
```

This object is the computer use toolset, Claude Platform's client toolset for desktop control.